Some costs shift to you when you stop using a customer's own API key. Usage of Claude Managed Agents, Message Batches, or billable code execution has no way to be charged to the customer under Linked billing (Claude Platform OAuth, beta), so your organization pays for it. Weigh that cost before the migration. A stricter case also exists: these features are unavailable to an organization that Anthropic has limited to billing customers.